**Decision guide: reading an asset's position in a bad actor ranking**

The breakdown-diagnosis skill in Anthropic's Claude for Manufacturing plugin has a batch mode that ranks "bad actors", meaning the assets that cause the most downtime. According to the skill, maintenance managers use this list to choose among four kinds of spending: a rebuild, a replacement, a PM (preventive maintenance) overhaul, or a spare that no one stocks today.

Claude is instructed always to produce two orderings, by total downtime minutes and by failure frequency, matching how the plugin's `daily-production-report` skill ranks its downtime log. The two lists identify different problems that call for different fixes, so an asset is read by its place on both.

**If the asset is high on minutes and low on frequency:** the skill reads this as one or two catastrophic failures. The pattern points at a major component, at a rebuild, or at a spare that should be on the shelf.

**If the asset is high on frequency and low on minutes:** this is a case of chronic small stoppages. The skill calls it usually the more fixable of the two patterns. It often comes down to a PM interval, an adjustment, or a design issue that everyone has learned to live with.

**If the asset is high on both:** the skill calls this asset the genuine bad actor and the easy decision.

A manager using the guide finds the asset in the minutes list, finds it again in the frequency list, and applies whichever of the three readings matches.